**`convert_intermediate_steps`**

`convert_intermediate_steps(intermediate_steps)` is a Python helper in the Claude Cookbook's LangChain XML agent tutorial (March 14, 2024, langchain 0.1.11). It loops over `(action, observation)` pairs and concatenates each tool name, tool input and result into one XML string:

```python
def convert_intermediate_steps(intermediate_steps):
    log = ""
    for action, observation in intermediate_steps:
        log += (
            f"<tool>{action.tool}</tool><tool_input>{action.tool_input}"
            f"</tool_input><observation>{observation}</observation>"
        )
    return log
```

The function exists for `agent_scratchpad`, the object that carries tool information within the agent logic and has to be converted to XML before it is fed to the LLM.